**Q: So my MCP traffic goes over Cloudflare. Doesn't that mean Cloudflare can see my tool calls and results?**

Cloudflare can't read them. The transport for MCP tunnels on Claude Platform (research preview on the Claude API) does run on Cloudflare's network, but requests and responses are wrapped in inner TLS, an encryption layer between Anthropic's back end and the proxy in your network. The proxy terminates that layer with a certificate held only by you, which leaves the payloads unreadable to Cloudflare. Connection metadata is different: Cloudflare receives the egress IP address of the cloudflared host, a cloudflared host fingerprint, connection timing and byte volume, and the `*.tunnel.anthropic.com` subdomain assigned to your tunnel.